**Intake checklist for Claude data requests**

Use this list when someone asks the platform team to pull organizational data about Claude. Settle each item before writing any code.

1. **Check whether the request is for audit or compliance data.** If it is, route it to Compliance API setup. That data uses its own key types, so its access is arranged apart from the analytics keys below.

2. **Check whether it concerns engagement or adoption.** Questions such as how many users are active or which connectors get used are product analytics, not audit data. In a Claude Enterprise organization they go to the Claude Enterprise Analytics API. The primary owner creates the Analytics API key (an Enterprise Admin API key with the `read:analytics` scope) in claude.ai. Send the developer to the endpoint reference, published under `api/beta/organization/analytics` at https://platform.claude.com/docs/en/api/beta/organization/analytics, which describes the endpoints for engagement, adoption and cost data.

3. **Check whether it concerns developer output in Claude Code.** For an organization on the Claude Platform, code changes and tool usage come from the Claude Code Analytics API. Ask an organization admin for a Console Admin API key (`sk-ant-admin01-...`), and note that this key cannot call the Claude Enterprise Analytics API.

4. **Check whether it concerns tokens and spend.** A request for the organization's token usage and costs goes to the Usage and Cost Analytics API rather than the Claude Code Analytics API.

5. **Flag known gaps in Claude Enterprise Analytics API numbers.** Claude Code activity through Amazon Bedrock is not returned. In organizations that use customer-managed encryption keys, `lines_of_code` and `commit_count` can be zero, and `pull_request_count` can be lower than the real number.